**One last step before I hand over the probe's `--json` file?**

Search it for any fragment of your API key or token. After that, it is safe to share.

The file comes from `drop_block_probe.py`, the script that replays captured Claude API requests to see whether preserved-thinking models (Claude Fable 5.1, Claude Opus 5.5 and others) accept or drop earlier `thinking` blocks. Its JSON holds request ids, statuses, entries, headers, digests, token counts and file names, with no message content.

That clearance covers only this report. The captures themselves are unredacted end-user conversations, and the output of the companion script `prefix_diff.py` quotes changed content, so neither should be passed around with it.